Imagine an invoice schema that opens with an optional `memo` and follows it with a required `total`. Claude Haiku 5.5 can jump straight to `total`, and from then on `memo` is out of reach, although the invoice text contains one. The model works forward through the schema's listing and never backtracks. Listing `memo` below the required fields is the recommended arrangement if it remains optional. This behavior is the property ordering rule of structured outputs on Claude 5.5 and earlier models, a group that includes Claude Mythos Preview.